A backend developer at a travel startup needs one of his agents to send an extra beta value with its API requests. He also worries that editing this setting will force Terraform to rebuild the agent.

The `anthropic_beta_agent` resource in the Anthropic Terraform provider (public beta) has a `betas` argument, a list of strings. Each string is a value to send in the `anthropic-beta` header. These values come in addition to two other sets: `managed-agents-2026-04-01`, which is always sent, and whatever the provider's own `betas` setting contains. He therefore does not have to list `managed-agents-2026-04-01` himself, and he adds only the extra value that this Claude Managed Agents agent needs.

As for the rebuild, changing only the `betas` list updates the resource in place.